Nobody at a construction-equipment rental firm remembers whether Claude was ever configured in the Slack channel for field mechanics. A developer wants that channel in Terraform and would rather not guess.

Looking up the channel with the Claude Tag API (beta, Claude Enterprise organizations only) answers the question and decides the next step.

If the lookup doesn't return the channel, the developer can just add an `anthropic_beta_claude_tag_slack_channel` resource from Anthropic's Terraform provider, which sets the channel up in Claude Tag and manages its settings.

If the lookup returns it, the channel is already set up. The developer then imports it, or writes each wanted setting into the resource's `settings`. Skipping both is costly: the first apply clears stored settings that `settings` leaves out, they can't be restored, and clearing them can turn Claude on or off.